**Q: Which browser permissions go on the Zoom Cobrowse agent iframe?**

The example agent portal in the Zoom plugin's customer support co-browsing guide sets five of them through the iframe's `allow` attribute: autoplay, camera, microphone, display-capture and geolocation, each followed by `*`. That plugin is a partner-built Claude plugin in the `anthropics/knowledge-work-plugins` repository, and this iframe is where the support agent views the co-browsing session. The element looks like this:

```html
<iframe 
  id="cobrowse-frame"
  width="1024" 
  height="768"
  allow="autoplay *; camera *; microphone *; display-capture *; geolocation *;"
></iframe>
```

No `src` is written in the markup, because the portal's script assigns it after fetching the agent's token.